Audience members at a virtual conference often leave a talk while the speaker is still presenting. Sven, the event platform's Windows engineer, needs his app to let go of everything it was displaying at the moment the attendee exits.

The `ScreenShareManager` example for the Zoom Video SDK, in the Zoom plugin of Anthropic's knowledge-work-plugins repository, does this with `CleanupAllShares()`, which it calls from the `onSessionLeave()` callback. The method walks `activeSubscriptions_`, the list of tracked shares. For every entry that is subscribed and has a share action (the object representing one share stream), it gets the share canvas and calls `unSubscribeWithView` with the share window handle. It then clears the tracked list.

```cpp
void CleanupAllShares() {
    for (auto& sub : activeSubscriptions_) {
        if (sub.isSubscribed && sub.action) {
            IZoomVideoSDKCanvas* canvas = sub.action->getShareCanvas();
            if (canvas) {
                canvas->unSubscribeWithView(mainShareWindow_);
            }
        }
    }
    activeSubscriptions_.clear();
}

void onSessionLeave() override { CleanupAllShares(); }
```